The cold emails a startup founder gets from his AI tools read stiffly, and he worries that prospects can tell a machine wrote them. He wants to know which model other senders found most natural. Customers of Clay, a sales outreach platform where users choose their model, gave feedback on this point. Anthropic's case study says they often reported that Claude performed best for crafting reliable, personalized email messaging. Mishti Sharma, Clay's Head of Product Marketing, said, "Customers regularly mention that emails generated via Claude sound more human and natural as compared to those written by other LLMs." LLMs are large language models. These were customer reports relayed by Clay, from the period when Claude 3 Haiku was a top choice on the platform.